**Hard prompts to Claude Sonnet 5.6 hit my client's timeout before any words appear, though the connection seems alive. What should count as activity?**

Count the empty `thinking_delta` events. A `thinking_delta` is the stream event that carries thinking content in the Claude Messages API. On Claude Sonnet 5.6 and Claude Opus 5.6, thinking summaries aren't streamed during the thinking itself: a block's summary, when there is one, comes only after that block's thinking is over. Until then, the deltas you receive have an empty `thinking` string.

A client that waits for visible characters sees that stretch as silence and gives up. Treat each `thinking_delta` as a sign of progress even when it holds no text, and reset your timer on it.